During a layout check, a production reviewer sees that some background chapters of a stock report break for a graphic after one paragraph, while others hold it until the end. She wonders whether that is a mistake.

It matches the layout in the initiating-coverage skill, from the equity-research plugin in Anthropic's financial-services repository. In Company 101, the background section that Task 5 assembles, three headings get a chart right after the first paragraph. Products & Services gets `chart_08_product_portfolio.png`, Industry Overview gets `chart_10_market_size_evolution.png`, and Competitive Landscape gets `chart_16_competitive_positioning.png`.

Two of them receive a second chart after the remaining paragraphs: `chart_11_industry_trends.png` for Industry Overview and `chart_17_market_share.png` for Competitive Landscape. Under the other five headings, the text is converted to Word paragraphs first and a single chart follows.